Upgrade to the newest SDK version before you rework the code that reads structured outputs or strict tool calls from Claude Sonnet 5.6. Add retries for 429 and 529 errors, which the API can send while it compiles a JSON output schema. Once a response arrives, let its stop reason decide the next step before you read any content. Accept JSON only if the stop reason is `end_turn`, and execute tool calls only if it is `tool_use`.